Finding a past transcript takes an email to colleagues when the files sit on attorneys' desktops or Google Drives, and somebody must then comb through several transcripts that might each run to hundreds of pages. Anthropic's case study says this storage pattern is often found at law firms that don't use Steno. The fix that Steno first offered was centralized storage, which holds all of a firm's Steno transcripts in one place.